**If I outgrow the reference files bundled with the scvi-tools skill, where does it send me for docs, models and bug reports?**

The scvi-tools skill in Anthropic's bio-research plugin names four key resources. The scvi-tools documentation is at https://docs.scvi-tools.org/, and the tutorials are on the same site at https://docs.scvi-tools.org/en/stable/tutorials/index.html. The Model Hub is hosted on Hugging Face at https://huggingface.co/scvi-tools. For issues, the skill links to the GitHub issues page of the scverse/scvi-tools repository at https://github.com/scverse/scvi-tools/issues. These complement the skill's own files, which include `references/troubleshooting.md` for debugging and `references/environment_setup.md` for installation or GPU problems.